**Works in the C# service, blank in the TypeScript one**

A bike-rental company has two services that call Claude. Both tag requests with a rider ID, yet only the C# service's Claude API spans show it. The TypeScript service's spans have an empty field.

The rider ID is sent as a `user.id` entry in OpenTelemetry baggage, the key-value pairs in a W3C `baggage` header, and the setup differs by language. Every Anthropic SDK except C# needs the W3C baggage propagator registered with OpenTelemetry. The TypeScript SDK also needs a registered context manager. Adding both to the TypeScript service covers the setup.

Two other conditions can still leave `user.id` off the spans in any language. The API drops an ID that contains an email address, so use an opaque value. The API also doesn't set `user.id` when your organization has a HIPAA or FERPA data-handling restriction with Anthropic.